**Output descriptions and return formats for programmatically called tools**

Tool descriptions matter in programmatic tool calling because Claude deserializes each result in code. On the Claude API (code execution version `code_execution_20260120` or later), three design practices apply. Describe the output in detail, covering its JSON structure and field types. Return structured data, since JSON or another machine-readable format works best for processing in code. Send back only the necessary data to keep processing overhead low. A compact result might look like this:

```json
[{"customer_id": "C1", "revenue": 45000}]
```